Diego's contract drafting assistant on the Claude API has layers that change at different speeds. The house style rules almost never change, the case brief changes per matter, and the conversation grows each turn. He wants a change in a later layer to leave the earlier ones reusable.

Prompt caching with explicit cache breakpoints handles this. Caching stores content the model has already seen so later calls don't reprocess it. Diego can place up to four breakpoints himself, each marking the end of a prefix (the repeating start of the prompt) that can be cached. If a later part changes, calls can still read the earlier parts from the cache.

In Python, a breakpoint is a `cache_control` marker on a content block, here on the system prompt text held in `prompt`:

```python
system = [{"type": "text", "text": prompt, "cache_control": {"type": "ephemeral"}}]
```